# Review: a Claude apps gateway deployment change

A pull request changes a Claude apps gateway, the container that relays Claude Code CLI requests to model upstreams. This gateway uses workload identity, a form of instance-metadata credential. The change adds one environment line:

```diff
+CLAUDE_GATEWAY_ALLOW_LOOPBACK=1
```

The description lists the intent: reach a sidecar telemetry collector on `localhost`, block all egress to the cloud metadata server, add an upstream whose provider isn't `anthropic`, and prepare a rollback by deleting an upstream's `groups` key and a policy's `code` key from `gateway.yaml`.

**On the loopback variable.** A sidecar collector is a valid reason, but the effect is wider than one URL. Every operator-configured URL loses the loopback block, and the boot-time warning about whether the pod can reach the metadata endpoint no longer runs. Please give the collector its own internal address if you can.

**On the egress rule.** Because this gateway uses workload identity, it has to reach the metadata server. Add an allowance for it.

**On the new upstream.** The server-side request forgery (SSRF) guard works differently here. At config load, the gateway refuses a `base_url` naming a blocked address or metadata hostname. After that, the provider's SDK connects with no DNS check.

**On the rollback edits.** Removing keys that a later release added is right, since the prior binary can otherwise fail to boot. Two edits need fixing. Change `code` back to `cli` instead of deleting it. Deleting only `groups` leaves that upstream open to every developer, so it can't merge as written.